Every code review on Henrik's platform team brings the same comment: someone has named something in the API description in a way that breaks the team's agreed style. As the API architect, he would prefer that a tool catch this so reviewers don't have to repeat it.

The `redocly-lint-rules` skill in the Redocly plugin for Claude addresses this, since one of its uses is when a user wants a convention enforced. The skill implements a Redocly CLI lint rule, and the rule goes in one of two places: the user's `redocly.yaml` or a custom plugin. It works for OpenAPI, AsyncAPI, Arazzo, Overlay, OpenRPC and GraphQL descriptions. Henrik's team keeps an OpenAPI description and a GraphQL one, and both formats are among those six, so he can bring his naming convention to the skill for either.